**How to tune approvals and memory in Claude Duet**

Claude Duet is Anthropic's proactive work agent, running on Claude Opus 5.5 by default. Because it acts on its own, it has to decide when to check in and when to ask permission. These steps use the controls described for the December 10, 2026 release.

1. **Know the baseline.** Anthropic reported that in the research preview Claude Duet sometimes raised matters that didn't need attention, or sought approval too often for routine tasks. The December 2026 version asked about a third less often before starting email, calendar, and document-related work.

2. **Read the recommendation.** A request for a decision comes with a recommendation attached, so you can decide quickly.

3. **Set a standing rule for routine actions.** A standing rule lets Claude Duet take a given action without checking with you. For example, you can let it post updates in a particular Slack channel without asking first.

4. **Expect approval requests for higher-risk actions.** For actions like payments and deletions, Claude Duet is still designed to ask for your approval before it proceeds.

5. **Understand the classifier.** This is a separate safety system that runs before important actions. It checks that the action Claude Duet is about to take is in line with your request, and it is the same safeguard that protects Claude and Claude Code.

6. **Decide about your writing style.** Claude Duet asks before it learns how you write.

7. **Clear history or memory when you want to.** You can delete your history, or reset what Claude Duet remembers.